`/deadlines`, the deadline-tracking skill of the legal-clinic plugin in Anthropic's claude-for-legal repository, is routed by flag. Its argument hint is:

```
[--add | --report (default) | --update [id] | --complete [id] | --close [id] | --horizon=N]
```

With no flag it runs `--report`, a cross-case rollup of overdue deadlines and those due in the next 3, 7 and 14 days, grouped by owner and by practice area, with unassigned deadlines flagged. `--update [id]` modifies fields and logs a dated note. The skill instructs Claude to confirm any write before committing it.